**Troubleshooting: Get project document metadata (Claude API compliance endpoint)**

The entries below cover `GET /v1/compliance/apps/projects/documents/{document_id}/metadata`.

**The response has no document text.** This is the intended behavior, because the endpoint returns metadata and omits the content body. Drop the `/metadata` suffix and call `GET /v1/compliance/apps/projects/documents/{document_id}` to get the text.

**It is unclear which ID belongs in the path.** The only path parameter is `document_id`. It is a string containing the tagged ID of the document, in the style of `claude_proj_doc_abc123`. Neither the filename nor the ID of the containing project goes there.

**It is unclear whether `x-api-key` must be sent.** The endpoint lists the headers `anthropic-version` (string) and `x-api-key` (optional string), so `x-api-key` can be left out. A request can instead carry the compliance API key in a header of the form `Authorization: Bearer $ANTHROPIC_COMPLIANCE_API_KEY`.

**Every document reports the same `mime_type`.** The field gives the MIME type of the document content, which is always plain text. Seeing `text/plain` on each document is correct, and the field cannot be used to tell documents apart.

**The `user` field is null.** Creator details, which consist of a tagged user `id` and an `email_address`, are returned as null in two cases: the creator's account has been deleted, or the creator is no longer a member of an organization that your key may read. Code that reads `user` should allow for either an object or null.